**Where did "Needs approval" go in the connector settings? I only see three other options when editing a role.**

It was renamed. In a custom role on a Claude Enterprise plan, the level previously called Needs approval is now Always ask. Connectors are the integrations your organization has added, such as Slack or Google Drive, and a role can set them to one of three levels: Always allow, Always ask, or Blocked. You can apply a single level to all connectors in one step, or customize the setting for an individual connector or even for an individual tool within a connector. These settings are on the Connectors tab of the role editor, reached from Organization settings > Roles.